UGC Video Ads Skills - Automations.app, a plugin in the Claude marketplace for user-generated content (UGC) video ads, has 17 skills. According to its listing, they cover creator briefs, first-three-second hooks, scripts, product demonstrations, testimonials, vertical 9:16 production, captions, editing, creative variants, testing, measurement, localization and compliance.